Cowork cloud scheduled tasks show up in Anthropic's Compliance API through their runs. Each run appears as a remote session, meaning a session in the cloud, and it has the same owner as the task. The session's `scheduled_task_id` field identifies the task whose run started it. That field comes from the remote session list endpoint, which also returns the owner, organization, status, timestamps, and `product_surface`.